A variable that routes Claude Code away from the Anthropic API may be absent from the shell and still take effect, because the `env` key in settings files sets environment variables for all sessions. Look there when the shell shows nothing. Once the named variable, for example `ANTHROPIC_BASE_URL` or `CLAUDE_CODE_USE_BEDROCK`, is unset, restart the session. Using a session with a direct Anthropic API connection also works. Either route clears the error "Remote Control is only available when using Claude via api.anthropic.com".